**The `mcp_tool_use` content block**

`mcp_tool_use` is the content block type that the Messages API returns when Claude calls a tool through the MCP connector, a beta feature for reaching remote Model Context Protocol (MCP) servers without a separate client. Besides `type`, the block has four fields: `id` identifies the call, `name` is the tool's name, `server_name` is the name of the MCP server, and `input` is an object of arguments.

```json
{
  "type": "mcp_tool_use",
  "id": "mcptoolu_014Q35RayjACSWkSj4X2yov1",
  "name": "echo",
  "server_name": "example-mcp",
  "input": { "param1": "value1", "param2": "value2" }
}
```